**We run on Claude Platform on AWS. I assumed I'd delete a user profile by calling `api.anthropic.com` with a bearer token. What should the request look like for us?**

On Claude Platform on AWS the request goes to a regional AWS host and is signed with SigV4 (AWS Signature Version 4) using your AWS credentials:

```bash
curl https://aws-external-anthropic.$AWS_REGION.api.aws/v1/user_profiles/$USER_PROFILE_ID \
    -X DELETE \
    -H 'anthropic-version: 2026-10-21' \
    --aws-sigv4 "aws:amz:$AWS_REGION:aws-external-anthropic" \
    --user "$AWS_ACCESS_KEY_ID:$AWS_SECRET_ACCESS_KEY" \
    -H "x-amz-security-token: $AWS_SESSION_TOKEN" \
    -H "anthropic-workspace-id: $ANTHROPIC_AWS_WORKSPACE_ID"
```

`--aws-sigv4` names the region and the `aws-external-anthropic` service, `--user` carries the access key pair, and two headers supply the session token and workspace ID. Stop sending the profile's `uprof_` ID before deleting it.